Two errors, `Unsupported protocol version` and `Method not found`, send a dual-version Model Context Protocol (MCP) client on STDIO back to its legacy version and the `initialize` handshake. The other outcome is that the server supports a new-style stateless version that the client shares, and that discovered version is used for later requests. Either result is the reply to one opening message: `server/discover`, with the client's preferred new version placed in the MCP Protocol Version `_meta` field. This exchange is the STDIO probe of SEP-2575, "Make MCP Stateless" (created 2025-06-18, status Final).